A coding agent often has to download dependencies while having no reason to contact the wider internet. Claude Managed Agents (beta) supports this in a cloud environment: restrict the network, then allow just the package registries and code hosts. Should the agent later need some other host, list it in `allowed_hosts`. The Python form of the registries-and-code-hosts configuration combines `limited` mode with the `allow_package_managers` flag:

```python
config={
    "type": "cloud",
    "networking": {"type": "limited", "allow_package_managers": True},
}
```